A `claude-cli://` deep link can identify a project by its GitHub `owner/name` slug, such as `acme/payments`, rather than by a file path. Claude Code then looks for a local clone it has previously seen and begins the session in it, falling back to the home directory when no clone matches. The slug goes in the link's `repo` query parameter.